Watching his terminal, a freelance developer named Tomás notices that his three draft variations do not start together. The lines `[1/3] Processing: ...`, `[2/3] Processing: ...` and `[3/3] Processing: ...` appear one at a time, and he suspects a bug.

His code comes from the Claude Cookbook's orchestrator-workers recipe in Python, where one LLM plans subtasks and worker LLMs carry them out, and this behavior is how it is written. Although the docstrings of `FlexibleOrchestrator` mention running subtasks in parallel, `process()` calls the workers sequentially in a plain loop:

```python
for i, task_info in enumerate(tasks, 1):
    print(f"[{i}/{len(tasks)}] Processing: {task_info['type']}...")
```

Each worker call finishes before the next begins. The class also holds only one model setting: `self.model`, which defaults to `claude-sonnet-5-5`, is passed to the orchestrator call and to every worker call. The pattern is not recommended when latency is critical, because multiple LLM calls add overhead.